FFmpeg is the audio dependency that Windows users of the ElevenLabs <> Claude cookbook's voice assistant install by hand when they meet PortAudio errors or playback failures. The cookbook, in anthropics/claude-cookbooks, says to get it from ffmpeg.org (https://ffmpeg.org/download.html) and then add it to the system PATH. PortAudio, the other system dependency, usually needs no separate step there: according to the cookbook it typically installs automatically with the sounddevice package on Windows.